A `send_email` tool that must wait for a person's yes is best served by the manual agentic loop on the Claude Messages API. If the agent remains on the SDK's beta tool runner, which executes requested tools automatically, one method holds across all SDK languages: ask for approval within the tool's own run function and, on a refusal, skip the action and return a "user declined" result. This is gating inside the run function.